A request body limit on your AI security server can take Inference hooks enforcement down for a Claude Enterprise organization. When file checks (beta) run with **Send file content** on and the server rejects big bodies, a series of large uploads can trip the circuit breaker, leaving prompts and files to fail or pass uninspected according to **Failure handling**. Raise the server's limit to the full request size, or else lower **Largest file size (MB)** so that file frames remain below what the server takes. The cause is that each HTTP `413` response counts as a failure.